A startup founder argues with her co-founder: now that AI writes code so cheaply, why spend time deciding things up front instead of just generating and seeing? CodeRabbit, an AI code review platform, took the opposite view when it used Claude to build an agent orchestration system, a layer that runs a structured planning phase before any code is generated. Its working thesis, as Anthropic reported on May 27, 2026, has two parts. Planning quality determines output quality. And the cheaper code generation gets, the more expensive it becomes to move in the wrong direction. This is the team's thesis, and it grew from a trend CodeRabbit noticed rising alongside AI coding throughput: code that compiles and passes tests but doesn't do what the team meant to build.